**Q: First trial for me, and people shouldn't know which treatment they're on. What will Anthropic's clinical-trial-protocol skill write about keeping that hidden?**

Concealing the assigned treatment is called blinding, and the skill in the anthropics/healthcare repository handles it in protocol Section 6.4 when the trial is blinded. The protocol states who is blinded, with participants, investigators, outcome assessors and data analysts as the groups to consider. It then explains how blinding is achieved, for example with a matching placebo of identical appearance, identical packaging and masked labeling. The skill also calls for blinded labels that carry the study ID and randomization number, identical administration procedures for all arms, and procedures to maintain blinding throughout the study.